At a nonprofit, the content editor has Notion and Slack linked to Claude but no general file storage. She wants to know whether a hunt for brand materials can still run and how much to trust its coverage.

It can run, with a caution. The Brand Voice plugin's discover-brand skill treats Google Drive, Microsoft 365 (SharePoint) and Box as primary file storage platforms. If none of the three is connected, it tells Claude to warn the user but proceed. The warning says that brand documents frequently live on those platforms, that discovery will go ahead with the platforms that are connected, and that results may have significant gaps. It also suggests connecting Google Drive or SharePoint. Her Notion connection counts as a document platform, so the skill's stop rule for zero document platforms does not apply.